Before approving an experiment in a sandbox AWS account, a platform team lead asks a simple question: what will actually get created, and will the agent's files survive? For the archived demo anthropics/riv2025-long-horizon-coding-agent-demo, built for AWS re:Invent 2025, the infrastructure README names four core resources in its AWS CDK stack.

An ECS Fargate cluster provides managed container orchestration. An ECS service keeps one container always on, set with `desiredCount: 1`. An ECR repository stores the container images. An EFS file system gives persistent file storage, which answers the second half of his question. AWS Backup takes daily snapshots of that EFS file system and keeps them for 35 days. Since the repository is unmaintained, he should read this list as a description of reference code rather than a production-ready template.